A freelance consultant is building a summary table for a retail client. For Claude's model and reply settings in Slack, each row shows the level a value came from and an identifier for that level. She cannot find an identifier to read for two of the levels.

The schema lists none for them. In the `anthropic_beta_claude_tag_slack_workspaces` data source of the Anthropic Terraform provider, which is in public beta, `items.sources.model` and `items.sources.reply_mode` each have six levels, the places a setting's value can come from. The nested schemas of `default` and `slack_default` list no attributes.

The other four carry identifiers. `slack_channel` and `slack_parent_channel` each hold `slack_channel_id` (starting with `slch_`), `slack_workspace` holds `slack_workspace_id` (starting with `slws_`), and `slack_grid_channel` holds a `slack` object with `channel_id` and `workspace_id`. She fills the identifier column for those four and leaves it blank for `default` and `slack_default`.